**Q: Why did the Claude Code Migration Kit need a third test run when Run 2 had already ported C to Rust?**

Runs 1 and 2 had dissolved away two paths, so they went untested: deny rules firing for real, and the Step 4 survey build. Run 3, a C → Rust run on 2026-06-11 on the forced expensive-referee path, was meant to exercise both, and also to live-test the fixes made after Run 2. According to the kit's RUN-NOTES.md, it used the same repository as Run 2 and reused the artifacts from Steps 1–2: the rulebook with all its amendments, the inventory and the depmap (dependency map). The translated targets were deleted to reopen the work queue.